**Q: We already run our own certificate system. What do we sign up for if we issue the server certificate for a Claude Enterprise MCP tunnel from it?**

That is the "your own server certificate" option, and it puts the most work on your side. You create the certificate authority (CA), then an Owner or Primary Owner adds it in claude.ai. You issue the server certificate for the tunnel stack's proxy, and you check and renew it yourself. The stack's setup component doesn't issue or renew it under this option.

What you gain is control over the key's location. The CA key stays in your own certificate system, while the setup token and "your own CA" options both have it in the deployment.